**OnChainDiligence: evidence for payments made by agents**

OnChainDiligence appears in the Claude marketplace on claude.com, where its listing carries an "Add to Claude" option. The listing describes it as independent evidence and reconciliation infrastructure for autonomous-agent payments, meaning payments that a software agent proposes or makes on its own. Its stated purpose spans both sides of a payment: inspecting the payment before execution, and independently verifying the evidence afterward.

According to the listing, OnChainDiligence helps answer three distinct questions. The first is what the agent was permitted to do. The second is what an external provider claimed happened. The third is what verifiable evidence establishes afterward. The first concerns permission, the second concerns a provider's account of events, and the third concerns what can be checked.

The functions offered to agents and developers follow the same before-and-after shape. Ahead of execution, a proposed payment can be inspected against caller-supplied policy, which means that the party making the request provides the policy. Signed receipts can be retrieved, and the receipt evidence can be verified independently.

Three activities lie outside its role. OnChainDiligence does not custody funds, so it does not hold the money involved. It does not hold signing keys. It also does not execute payments. An agent that has had a proposal inspected by OnChainDiligence therefore still needs something other than OnChainDiligence to carry the payment out.